**Which client method sends the request for a browser agent?**

*I always call `client.messages.create`. Same thing when a browser driver is in my tools list?*

Anthropic's manual-loop example for the browser toolset goes through the beta Messages API instead, so the call is `client.beta.messages.create`. The toolset class is in beta in the Python and TypeScript SDKs. In Python, the request looks like this:

```python
messages = [{"role": "user", "content": "Open example.com"}]

response = client.beta.messages.create(
    model="claude-opus-5-6",
    max_tokens=1024,
    tools=[browser],
    messages=messages,
)
```

`browser` is your driver instance, a subclass of `BetaAbstractBrowserToolset20260801`, passed straight into `tools`. The conversation opens with the single user message "Open example.com", the model is `claude-opus-5-6`, and output is limited to 1024 tokens. The example repeats this request on each pass with the updated `messages` list.